Adding a phrase like "run code to verify this" to a prompt is the way to ask Claude to run code on a borderline question in the Claude API. The explicit wording matters because supported models such as `claude-opus-5-6` reply without code to creative, conversational, and factual requests, simple translations or unit conversions, simple arithmetic, and well-known math facts, even when the request includes the sandboxed code execution tool.